A records manager is asked to support a company-wide Claude Enterprise rollout. The pilot group kept its own history by copying conversations into documents, so some records are partial and no two look alike.

Smarsh Capture solves the consistency problem by connecting directly to the Claude Compliance API, through which security and compliance platforms access Claude activity. It helps organizations monitor and retain Claude Enterprise interactions, giving structured access to Claude conversations, consistent complete records, and support for audit and regulatory response.

Getting there takes the Primary Owner, because no other role can enable the Compliance API. The toggle is at Organization settings > API. On that page the Primary Owner can create a key covering every linked organization, whereas an Owner's key covers only their own. The records manager's team then follows the Smarsh setup guide.